**Common Journal Entry Errors**

A journal entry can fail in its mechanics, its timing, its amounts or its accounting treatment. The `journal-entry-prep` skill in Anthropic's finance plugin, published in the knowledge-work-plugins repository on GitHub, lists 12 common errors to check for: unbalanced entries, wrong period, wrong sign, duplicate entries, wrong account, missing reversal, stale accruals, round-number estimates, incorrect FX rates, missing intercompany elimination, capitalization errors and cut-off errors.

Three of these concern the mechanics of debits, credits and accounts. An entry is unbalanced when its debits do not equal its credits. The skill notes that the system should prevent this but that manual entries still need checking. A wrong-sign error occurs when a debit is entered as a credit, or a credit as a debit. A wrong-account error sends the entry to an incorrect general ledger (GL) account, and the skill singles out similar account codes as a particular risk.

Two errors concern the amounts themselves. Round-number estimates are suspiciously round figures that may not reflect actual calculations. Incorrect FX (foreign exchange) rates affect foreign currency entries, which can use either the wrong exchange rate or the wrong date.

Another pair concerns treatment. A missing intercompany elimination arises when an entry between entities has no corresponding elimination. Capitalization errors can point either way: an expense that should have been capitalized is one form, and a capitalized item that should have been expensed is the other.

The skill states that it does not provide financial advice and that qualified financial professionals should review all entries before posting.